**Matching a schema without forcing a tool call**

Developers who need predictable data from the Claude Messages API should first identify what has to conform. If the arguments that Claude passes to a tool must match the tool's `input_schema`, the feature to use is strict tool use, turned on by `strict: true` in the tool definition. If the response itself must arrive in a fixed JSON shape, the feature is structured outputs. In both cases `tool_choice` remains `auto`. That matters on models such as Claude Opus 5.6 and Claude Sonnet 5.6, where the forcing types `any` and `tool` produce a 400 error.